**An open pull request still shows the old classifier result**

After you change the question that a Claude Approvals classifier asks, open pull requests don't update at once. Each one holds its existing check until Approvals evaluates it again, for example after a push or a rerun, and at that point the old answer is discarded so a new run can happen. The change itself only matters after it reaches the default branch, in the classifier's `def.yml` or `prompt.md`. Claude Approvals is available as a public beta to Team and Enterprise organizations.